**Q: My team has to upload response files to our Enterprise Frontier Safeguards bucket on Google Cloud, but a colleague says Anthropic's folder is strictly hands-off. Who's right?**

Your colleague is right about everything except one path. In a Google Cloud bucket used for customer-owned storage (part of Enterprise Frontier Safeguards, in beta), there is a folder named after your Anthropic organization ID. Don't change, move or delete the objects in it, and don't add objects of your own there.

The single exception covers your case: your team's response files go under `review-responses/` inside that folder. The exception is only for response files, so any other upload stays out of the organization ID folder.